**Listed in Claude but failing to open**

An MCP App can appear on Claude's Artifacts page and then fail when someone opens it from there. One cause is punctuation in the marked tool's identifier. Names such as `open__studio` (consecutive underscores), `open..studio` (consecutive dots) or `open._studio` (a dot beside an underscore) don't stop the listing, yet they can break the launch from the entry point. The fix is to keep those sequences out of the `name` of the tool marked as a global entry point.